`/run/swa-agent/anthropic` is where spiffe-helper writes the JWT-SVID, the Idira Secure Workload Access (SWA) token used to reach the Claude API. Backing it with memory keeps the token off disk. On Kubernetes, mount an `emptyDir` volume with `medium: Memory` at that path in the sidecar and in the application container. On VMs and bare metal, use a tmpfs directory, and have the service create it at start because a reboot clears tmpfs. In systemd:

```text
RuntimeDirectory=swa-agent/anthropic
RuntimeDirectoryMode=0700
```